The head of a 900-person engineering organization reads about AI systems that automate development chores and wonders whether the vendor usually serves companies of his size or mostly small teams. The vendor is Factory, and the systems are its Droids, which are powered by Claude and automate labor-intensive tasks throughout the software development lifecycle. Anthropic's Factory case study says the Droids serve enterprise customers and that Factory typically works with organizations that have hundreds to thousands of engineers. A department of 900 sits within that typical range. The focus fits Factory's stated approach of creating autonomous systems that understand and navigate the complexities of large-scale software development.